A bookkeeping app lets shop owners export their sales as a CSV and ask an agent to find unusual months. The developer has been pasting the rows into the first message, but would rather have the spreadsheet available to the agent as an actual file at a known location.

Claude Managed Agents supports this by mounting an uploaded file into a session. In the TypeScript SDK, the file is uploaded first, and its ID is then listed under `resources` when the session is created:

```ts
const uploaded = await client.beta.files.upload({ file })
const session = await client.beta.sessions.create({
  /* ... */
  resources: [{ type: 'file', file_id: uploaded.id, mount_path: '/data.csv' }],
})
```

Each file resource has `type: 'file'`, the `file_id` returned by the upload, and a `mount_path` that says where the file is mounted. That path must be absolute, so `/data.csv` is valid and a relative `data.csv` is not.